Anthropic's 2026 Agentic Coding Trends Report predicts that three multipliers will drive acceleration in software development. They are agent capabilities, orchestration improvements and better use of human experience. The report expects the three to compound, because each one enables the others, and so it forecasts step-function improvements rather than linear gains. This prediction is listed under Trend 6, on software development economics.